While building an internal dashboard for a tutoring startup, Priya adds a button that switches a paused Claude API key back on. She is unsure what to send to identify the key: its display name, the secret value, or something else.

The Enable API Key endpoint in the Claude API's beta organization API identifies the key by its ID. It takes one path parameter, `api_key_id`, a string such as `apikey_01BcDeFgHjKmNpQrStUvWxYz`. Priya places that ID in the URL:

```
POST /v1/organizations/api_keys/apikey_01BcDeFgHjKmNpQrStUvWxYz/enable
```

The endpoint also accepts an optional `anthropic-version` header, which is a string, for example `anthropic-version: 2026-10-21`.

Her button makes sense for disabled keys only. Archived or expired keys can't be turned back on, and a disabled Admin API key needs the Console.